`bundle_id` is the only path parameter of Get Bundle Plugins, a beta Claude API endpoint that lists the identifiers of the Plugins held by a Claude Tag Bundle. It is a string containing the Bundle's identifier, and that identifier starts with `capp_`. The value goes between `bundles/` and `/plugins` in the route:

```
GET /v1/organizations/claude_tag/bundles/{bundle_id}/plugins
```

One value of this form is `capp_011CZkZjLP1cWxj5EtMmdgbq`.